The same token endpoint at a 3D-printing queue service already receives several kinds of signed tokens. Now that customers' Claude agents are joining, a developer needs a way to tell the new kind from the rest.

What Anthropic presents for Claude Managed Agents is a workload authorization grant (beta, available by request). It is a short-lived JSON Web Token (JWT) that names both the agent and the organization it belongs to, and its format is based on the Workload Authorization Grant draft specification. The marker the developer wants is the `typ` header, which is `oauth-wag+jwt`. A decoded header looks like this:

```json
{
  "alg": "ES256",
  "typ": "oauth-wag+jwt",
  "kid": "key-..."
}
```

The authorization server has to confirm that `typ` value before it issues any access token. The type check is one of several required checks, alongside issuer, signature, audience and others.